A publishing house exports editors' claude.ai chats into its archive. An editor asked Claude to rewrite a style guide four times in one conversation, but the archive holds a single copy. The exporter removes duplicates by the document's identifier, so the drafts overwrote each other.

That style guide is an artifact, a versioned document the assistant generates or updates. With the Compliance API for Claude Enterprise organizations, Get chat messages lists it in the `artifacts` array of a message. An artifact can be revised across several assistant turns in the same chat. Its `id` (such as `claude_artifact_01HqRsTuVwXyZa2BcDeFgH4J`) stays the same, and every revision gets a new `version_id` (such as `claude_artifact_version_01KmNpQrSt3UvWxYz5AbCdEfG`).

To keep the whole history, store one record per `version_id` and group those records by `id`. Walking `chat_messages`, which is sorted by `created_at`, gives the turns in which the revisions appear.